**We sell a product with Claude inside, and our customers use it. Anthropic's Verification Portal verified our Azure subscription but stopped short of linking it. My instinct is to tear down the Azure setup, redo it, and link again. Good plan?**

Skip both steps. Access was verified, so leave the setup in Azure exactly as it is.

Because your own customers use Claude through your product, you also shouldn't link again. Contact your Anthropic account team instead.

The advice differs for organizations whose customers don't use Claude through their product. They leave the Azure setup alone too, but their next step depends on the message that the Verification Portal shows, and some of those messages do call for linking again.